Four kinds of workplace knowledge each get their own place in the full knowledge base that Claude is told to keep. Information on the company, its teams and its tools goes in `context/`. Project details go in `projects/`, and complete profiles of individuals go in `people/`. The full "decoder ring" of shorthand is the file `glossary.md`. All four sit inside the `memory/` directory defined by the memory-management skill of the productivity plugin, in Anthropic's GitHub repository anthropics/knowledge-work-plugins.